Long genealogy reports come back from Claude Sonnet 4.6 as JSON family trees that sometimes end mid-branch. The hobbyist maintaining the site turns to Claude Platform's structured outputs troubleshooting for JSON that is cut off and starts doubling room for output because one note says to.

That note wasn't written for this model. Three pieces of the cut-off advice describe only models later than Claude 5.5: leaving room for twice the output, the note about output that the response doesn't return, and the note about stopping before the limit. Claude Sonnet 4.6, like Claude Mythos Preview and every model numbered 5.5 or lower, falls outside them. The maintainer should set those three notes aside when diagnosing the truncated family trees on Claude Sonnet 4.6.